**The price floor in the commerce-agents merchant agent**

The floor is an item's minimum price, and the merchant agent in Anthropic's commerce-agents treats it differently for two kinds of write. A price update below the floor is refused. A promotion that takes an item below its floor is staged, with a note naming the item and the floor, because a clearance below cost is a decision the operator may make knowingly. So that the ledger can write that note, the backend passes each target's `PricingContext` as `pricing=` when staging.